**Getting back to NORMAL mode in Claude Code**

When you finish typing in INSERT mode or selecting in VISUAL mode with Claude Code's vim-style editing turned on, you return to NORMAL mode with one of two keys. The first is `Esc`. The alternative is `Ctrl+[`, which needs v2.1.242 or a later Claude Code release if your terminal uses the Kitty keyboard protocol.